**For wireless debugging of my Zoom Flutter app, I think pairing alone isn't enough and I have to connect separately. Do I have that right? And what if it drops?**

You have it right. According to the Flutter troubleshooting guide in the Zoom plugin for Claude, wireless debugging with ADB on a physical device takes two steps in order: `adb pair` first, then `adb connect`.

When the connection drops, the guide says to rerun the connect command with the device's IP address and connect port, and then to verify the result:

```bash
adb connect <ip:connect-port>
adb devices -l
```